**Self-hosted sessions: `memory_store` support by platform**

`memory_store` is the resource type that attaches a memory store (beta, text documents that persist across sessions) to a Claude Managed Agents session. Self-hosted environments accept this type and no other, and the attachment looks the same as it does for cloud sessions: an entry in `resources` at creation. Two platforms are excluded. Sessions on self-hosted environments cannot use memory stores on Claude Platform on AWS or on Claude Models on Google Cloud (Anthropic managed).